A podcast tool sends very long transcripts to Claude and asks for detailed show notes. On the longest episodes the notes end abruptly, yet the developer's check for the request's output limit never triggers.

A different limit can explain this symptom. In the Claude Messages API, the `stop_reason` field says why Claude stopped generating. The value `max_tokens` means the response reached the request's `max_tokens` limit, while `model_context_window_exceeded` means the response filled the model's context window. The tool should treat such a response as truncated and avoid publishing it as finished notes. A Python check:

```python
if response.stop_reason == "model_context_window_exceeded":
    print("Show notes are truncated")
```

If a request enables Resumable Messages, a beta feature that lets one turn span several requests, it follows that feature's handling of `model_context_window_exceeded` instead.